**Troubleshooting: `400` when setting `reply_mode` on a Slack channel**

*Applies to the Claude Tag API (beta, Claude Enterprise organizations only).*

**Symptom.** A request that sets `reply_mode`, the setting for how Claude participates in a Slack channel, comes back with `400`.

**Check the shape of the value.** It must be an object with a known `type`. A string, an object lacking `type`, and an object with an unknown `type` are all refused, on channels and workspaces alike.

```json
"reply_mode": "mention_only"
```

The line above fails. This one has the right shape:

```json
"reply_mode": {"type": "mention_only"}
```

**Check whether the mode is available.** Two modes are not offered everywhere. `always_awake` might be unavailable in a particular channel, and `thread` might be unavailable to your whole organization. Sending either one where it isn't available returns `400`. The one exception is a channel that already stores that mode.

**For `thread`, check the kind of channel.** The mode is never available in:

- a channel in which Claude hasn't been used yet, including one that your own request is setting up;
- a code channel, meaning one started from another channel;
- a channel shared with another organization or across workspaces.

A request that sets up a channel Claude has never been used in and asks for `thread` at the same time falls under the first case.

**Read the error code, if there is one.** When the refused request also set the channel up, `error_code` is `slack_channel_set_up_settings_refused`. In every other case a refused reply mode produces a `400` with no `error_code`, so a missing code is expected and you need to work through the checks above.